Building a before-and-after view of a Claude Tag domain entry starts with the newest rule event in the Activity Feed, which supplies the "after" side. The "before" side is the previous rule event for that same entry, and you recognize it because both events share one `rule_id`. Differences between their fields are the change. Rewritten path pattern or path prefix text stays invisible in this view, so read the domain entry or the credential for it, or use claude.ai for a read-only credential's paths. Access to the Claude Tag API is in beta and restricted to Claude Enterprise organizations.